Qualified Health's Claude-powered patient-identification platform started in cardiology, but Dr. Peter McCaffrey of the University of Texas Medical Branch (UTMB) said it "isn't just a cardiology tool." He argued that the same problem exists everywhere, citing a patient in GI (gastrointestinal care) with early cirrhosis and someone in vascular with an aneurysm that has never been flagged. "The information is there. We just haven't had a scalable way to surface it," he said. For McCaffrey, the role of AI is to bring buried issues forward so clinicians can decide, not to make medical decisions itself.